**Reviewing a pull request that sends `POST` to `/v1/sessions/{session_id}/resources/{resource_id}`. Doesn't `POST` mean create? I'm worried it makes a duplicate.**

That request is an update. Claude Managed Agents (beta) modifies session resources and environments with `POST` on the item's own path:

```
POST /v1/sessions/{session_id}/resources/{resource_id}   UpdateResource
POST /v1/environments/{environment_id}                   UpdateEnvironment
```

The trailing ID is what separates these from the calls that add something new. Without it, `POST /v1/sessions/{session_id}/resources` is AddResource and `POST /v1/environments` is CreateEnvironment. When you review, check that the ID is present in the URL.

SDK users see the distinction in the method names: `client.beta.sessions.resources.update` and `client.beta.environments.update` in Python and TypeScript. Hand-written HTTP requests need `anthropic-beta: managed-agents-2026-04-01`.